**We offer Enterprise Frontier Safeguards to customers. Do Access Transparency rules change in all our organizations?**

*We have one organization for customer traffic and another for internal tools. Someone told me the special rules hit the whole company.*

They don't reach that far. For a company that offers Enterprise Frontier Safeguards (EFS, in beta) to its customers, different rules govern Access Transparency, the feature that records Anthropic personnel access to covered data. Those different rules apply solely in the organization that carries your customers' traffic, so your internal-tools organization isn't subject to them. This holds on Claude Platform, Claude Models on Google Cloud (Anthropic managed) and Claude Platform on AWS alike. To learn where Access Transparency is active across your organizations and workspaces, ask your Anthropic account team.